For years, a shift-scheduling app for restaurants has set by hand how many tokens the model may spend reasoning before it proposes a roster. Moving to Claude Fable 5, the developer looks for the right number and for a switch that enables reasoning.

That manual approach is extended thinking, the `budget_tokens` mode found on earlier models. Claude Fable 5 (`claude-fable-5`) uses adaptive thinking, in which the model itself decides how much to think. On Claude Fable 5 adaptive thinking is always on, so there is nothing to enable. The control that steers it is the effort parameter, whose default for Claude Fable 5 on the Claude API is `high`. A roster request that leaves effort unset therefore runs at `high`, and the developer adjusts effort when she wants to influence how much the model thinks.